**Is there a Claude-specific image method in the Swift package? I looked on `ClaudeLanguageModel` and expected one for vision.**

You pass images through Apple's API instead. With Claude for Foundation Models, the beta Swift package that makes Claude a model in Apple's Foundation Models framework on the OS 27 betas, image content goes through the framework's standard session API, and the package converts it to the Claude API's image format for you.

Support depends on the model. Each `ClaudeModel` declares what it accepts, and those whose capabilities include image input declare the framework's vision capability. Claude's Vision documentation covers the requirements that the images themselves must meet.